What needs limiting: a single reply, or everything one agent session spends? On the Claude Platform, the length of one response is capped with `max_tokens`. The total spend of one Claude Managed Agents session is capped with a session budget instead. Neither replaces the other, because they measure different things, and the last line of defense behind the pair is a workspace spend limit.